**Three or four bullets on the latest quarter**

Buy-side and sell-side analysts want segment-level specifics from an earnings recap rather than strategic themes, according to the S&P Global plugin's tear-sheet skill. Three or four bullets therefore report which business lines sped up or slowed down and what was said about cost structure or profitability trends, with the reporting quarter and its date identified. On the equity research tear sheet, these investment-focused bullets appear under the heading Recent Earnings Highlights.